**Where `"deleted"` is a valid task status (Python Agent SDK)**

The value `"deleted"` can be sent when patching a task, but it is not among the statuses returned when reading or listing tasks. In the Python Agent SDK, it is one of four choices for the `status` input of `TaskUpdate`, along with `"pending"`, `"in_progress"` and `"completed"`. Output from `TaskGet` and `TaskList` is limited to those other three.

```python
{
    "taskId": "task-a",
    "status": "deleted",
}
```

With Claude Code v2.1.268 or newer, the Task tools need an opt-in except on Claude Opus 4.7, Claude Sonnet 4.6, Claude Haiku 4.5 and earlier models.